**So which is it for self-hosted Claude Managed Agents: do I set the `ANTHROPIC_*` environment variables or unset them? I've seen both advised.**

Both, depending on the command. The `ant` CLI needs `ANTHROPIC_BASE_URL` and `ANTHROPIC_API_KEY` (your server API key) in its environment, or it calls the hosted service. If your shell forgets variables between commands, set them every time:

```bash
ANTHROPIC_BASE_URL=http://127.0.0.1:8400 \
ANTHROPIC_API_KEY=$(grep '^CMA_SERVER__API_KEY=' .env | cut -d= -f2) \
ant beta:agents list
```

Docker Compose is the reverse. Given those values during `docker compose up`, it passes them to the server, which then calls itself instead of the Claude API. Strip them with a prefix:

```bash
env -u ANTHROPIC_BASE_URL -u ANTHROPIC_API_KEY -u ANTHROPIC_AUTH_TOKEN \
  docker compose up --build -d
```